Phase 1 of the agent build order in `prompts/BUILD_PLAN_TEMPLATE.md`, from the archived anthropics/riv2025-long-horizon-coding-agent-demo repository, creates two things: the shared types and a frontend scaffold built with React, Vite and Tailwind. In the template's monorepo layout, shared types live in `shared/` and serve as the source of truth for the API contract. The template states the phase this way:

```
Phase 1: Shared types + Frontend scaffold (React + Vite + Tailwind)
```